# One block, three meanings: modeling `web_search_tool_result` in Python

Web search in the Claude Messages API reports each search in a `web_search_tool_result` block, and the shape of that block's `content` field says what happened. A parser should treat the field as one of three cases.

**A list with items** is a search that found pages. Every item has the type `web_search_result` and four further fields: the source page's `url`, its `title`, a `page_age` telling when the site was last updated, and `encrypted_content`, which has to go back to the API in multi-turn conversations.

**An empty list** is a search that ran correctly and matched nothing. It is a success with zero results.

**A single object** is a failure. Here is one raised because the maximum number of web search tool uses was exceeded:

```json
{
  "type": "web_search_tool_result",
  "tool_use_id": "srvtoolu_a93jad",
  "content": {
    "type": "web_search_tool_result_error",
    "error_code": "max_uses_exceeded"
  }
}
```

All three cases arrive with HTTP status 200, so the status line cannot separate them. This Python function takes one block, parsed from the JSON response body into a dict:

```python
def classify(block):
    content = block["content"]
    if isinstance(content, dict):
        return "failed", content["error_code"]
    if not content:
        return "no_matches", []
    return "found", [(r["title"], r["url"]) for r in content]
```

The type check comes first for a reason. An error object is a non-empty dict, so it passes a simple truthiness test, and a loop written for result lists would then iterate over its keys instead of over search results.